**Claude API returned `stop_reason` "tool_use". Claude ran my tool already, right? Where's the output?**

No, the tool hasn't run yet. In the workflow described by the evaluation set of the Claude Cookbook's Retrieval Augmented Generation guide (July 2, 2024), a "tool_use" stop reason means that Claude has made a request, and your client handles what follows:

1. Extract the tool name and input from Claude's request.
2. Execute the tool code client-side, in your own application.
3. Send Claude a new message containing a `tool_result` content block, which carries the tool's results.

The output you are looking for is produced in step 2 by your code, and step 3 is how Claude receives it.